**Q: `domain_read_only` — what does this error mean in the Claude Tag API, and can I see it coming?**

It means that you tried to update or delete a read-only domain entry. An entry in a Claude Tag Bundle becomes read-only when it has a setting that the API can't set, such as a condition, its own priority, or an approval requirement. Both updates and deletes on such an entry return `400` with `domain_read_only`.

You can predict it, because reads still work. Fetch the entry with `GET /domains/{domain_id}`, or list the Bundle's entries with `GET /domains`, and check the Boolean `read_only` field. If it's `true`, skip the write. The Claude Tag API is in beta, and only Claude Enterprise organizations have access.